**Decision guide: which activity explains a change in where an artifact appears?**

Members sometimes ask why an artifact shows up in a new place, or no longer shows up where they expect. The Claude Compliance API endpoint `GET /v1/compliance/activities` has a separate activity type for each cause. Choose the value for the `activity_types[]` filter by the symptom.

| Symptom | Activity type |
|---|---|
| The owner cannot list the artifact | `claude_artifact_listing_lock_updated` |
| It is first among the organization's shared artifacts | `claude_artifact_organization_pin_updated` |
| A design system is in every member's picker | `claude_artifact_type_pin_updated` |
| The default design system is different | `claude_artifact_type_default_updated` |
| It is in another folder, or in none | `claude_artifact_moved` |

**Listing lock.** An organization admin can lock an artifact as unlisted so that its owner cannot list it again. The same type records removal of the lock. Locking leaves unchanged the set of people who can open the artifact.

**Pins.** The organization pin puts an artifact at the front of the shared artifacts, while the type pin applies to one artifact type, such as design systems. Each activity type covers both pinning and unpinning, and neither pin grants or removes the ability to open the artifact.

**Type default.** This activity records the organization's default artifact for a type being set or cleared. Neither artifact named in the record is modified.

**Moves.** A move into, out of or between folders is recorded whether the owner or someone else made it, and whether or not a folder is shared. An artifact that leaves its folder as part of another event, such as its own deletion or the erasure of an account, might have no move record.